Sorting Claude models into groups for a settings screen calls for three precautions: don't infer the group from a model's `id`, handle a model that has no group, and expect groups that don't exist yet, because Anthropic might add lines. The value to group on is `opus` for both Claude Opus 4.5 and Claude Opus 4.6, and `null` for a model outside every line. The Models API returns it in the `line` field.